**Q: I help out at a community center, and people often bring me legal problems they can't afford a lawyer for. Did Anthropic's legal launch include anything for ordinary people, or was it all for law firms?**

Part of it was aimed at the public. In its "Claude for the legal industry" release, Anthropic introduced four MCP connectors under a public-service heading: BoardWise, Courtroom5, Descrybe and Free Law Project. An MCP connector is a link that lets Claude work with an outside system or service. Free and low-cost tools from those four organizations are available to Claude users through the connectors. BoardWise serves licensed professionals facing state board matters, Courtroom5 serves people in civil court without an attorney, and Descrybe and Free Law Project supply legal research tools and court data.